An amateur astronomy society lets an agent refine its observing notes all year and hopes to print "how our notes changed" in the December newsletter. The volunteer developer intends to fetch every old draft the week before the deadline.

That plan would come up short. In a Claude Managed Agents memory store (beta), each change to a memory creates a memory version, and a version is retained for 30 days counted from when it's written. After that it might be deleted. One exception applies: the recent versions of a memory that is still live are always kept, whatever their age. That exception doesn't promise twelve months of drafts for a note edited often. To hold history longer, export versions through the API within the 30 days: list the store's versions, retrieve each one for its full `content`, and save them in the society's own storage.